Extra tool rounds and longer output after a Claude model upgrade, with accuracy unchanged, point to a cause in the prompt. A newer model (Claude Opus 5 compared with Claude Opus 4.8, for example) takes literally the directions that once compensated for its predecessor. Look for a required step-by-step procedure, a reasoning scratchpad built by hand, "be maximally thorough," or "verify twice." These over-specific instructions are the most common form of stale prompt text.